**Keeping the Claude API key out of Python code**

A Python program can authenticate to the Claude API without passing a key in code. One option is to set `ANTHROPIC_API_KEY` in the environment, or to put it in a `.env` file and call `load_dotenv()` from `python-dotenv`. The other is to run `ant auth login`, which creates a profile. Whichever you choose, the credentials are picked up automatically by the SDK client, `anthropic.Anthropic()`.

```python
import anthropic
from dotenv import load_dotenv

load_dotenv()
client = anthropic.Anthropic()
```